**SDK and tool rules in Resumable Messages**

Resumable Messages, the Claude Platform beta for resuming a turn (header `resumption-2026-10-08`), carries special-case rules for use through the SDK and for use with tools. Tool blocks show how this matters. A request with no resumption token whose `messages` ends in a server tool call or a server tool result fails with a 400 error and the code `resumption_token_required`. Retrying a resuming request can run server tools again. For a request that enables the feature, its troubleshooting fixes replace the steps that other features give for the same stop.